# Design note: what MCP Apps expects of a host

**Context.** A team is adding MCP Apps support to its MCP host. MCP Apps is the official Model Context Protocol extension for interactive user interfaces, and the MCP Apps Working Group standardizes its interoperability and security contract. User experience and visual design stay with the host.

**Security requirements.** The group's success criteria expect conforming hosts to implement the documented requirements in four areas: sandboxing, permissions, content security policy, and auditability. The conformance suite is the stated means of verifying this. The host design should therefore account for all four.

**Portability.** Another criterion is that MCP Apps can run unmodified across multiple major hosts. A host that required authors to alter their apps would work against that goal, and against the group's wider aim for MCP Apps to be the standard UI layer of the agentic web.

**Work in progress.** Two relevant workstreams are listed as In Progress in the group's charter (initial version 2026-05-21), and @idosal champions both:

- The security workstream formalizes the security model and extends sandboxing and permissions.
- The conformance and cross-host interoperability workstream covers an official validator, public platform tests, and compatibility reporting.

**Consequence.** Because sandboxing and permissions are being extended, the team should not treat its first implementation of them as final. The validator and platform tests belong to an unfinished workstream, so their current state needs checking before the team's test plan depends on them.